Input sanitization against prompt injection, rate limiting, origin validation and Zod schemas as the single source of truth made up the security model that a first-time programmer had Claude Code design before any feature was written. He also had it produce the specs and a staged action plan, and afterwards he checked every feature diff by diff. He compared the job to that of a site foreman overseeing Claude's technical execution. The builder was Benjamin Torralbo, and the project was MaestrIA, winner of the "Keep Thinking" Prize at the Built with Opus 4.7 Claude Code hackathon.